**How to start an MCP tunnel domain or ID correction with Argo CD**

This how-to covers a Claude Enterprise MCP tunnel deployed through Argo CD whose stored tunnel domain or tunnel ID is wrong. Argo CD installs use the Helm instructions at every point where Argo CD has no instruction of its own. The same rule covers `kubectl apply` installs, Kustomize included. Helm commands assume `values.yaml` and the name `mcp-tunnel`, so an install with another name substitutes that name in every step and command.

1. **Confirm that the procedure applies.** Look at the tunnel's page in claude.ai. A **Beta** badge, a **Beta token** label, or a missing **Connect tokens** section marks a research preview tunnel. In that case, continue only on release 3.0.0 or later. On anything earlier, upgrade from research preview or contact your Anthropic account team.
2. **Turn off automated sync.** Do this before touching any value. With automated sync on, Argo CD deploys each edit immediately, and the corrected value must stay undeployed until later in the procedure.
3. **Handle `setup.skip`.** Write down its current value, then set it to `false`.
4. **Get the correct values.** Ask an Owner or Primary Owner to open the correct tunnel from **Organization settings > Tunnels** in claude.ai and read out the domain and ID.
5. **Edit the wrong value.** Change `tunnel.domain`, `tunnel.id`, or both in your values, and do not deploy the change yet.

After step 5, the next task is to decide whether the install needs credentials for the correct tunnel.